**Q: Salesforce already has the opportunity stage, so I figured Claude Cowork only needs the CRM record and maybe the latest call. Why bother with more?**

More history and your own files give Claude a fuller picture. Naming the last three Gong calls in your prompt gives Claude enough history to notice what the buyer keeps coming back to, and that repetition is where the "what they care about" part of a prep sheet comes from. For deal status, keep the mutual action plan and your personal notes in the working folder. Claude Cowork then reads where the deal stands from the documents you actually maintain, not just from the CRM stage field.